Five numbers summarize a batch's requests in the example response to a cancel call on the Claude Message Batches API: 50 `succeeded`, 100 `processing`, 10 `expired`, 30 `errored` and 10 `canceled`. They are grouped in one object named `request_counts`. The same response gives an address made of `https://api.anthropic.com/v1/messages/batches/`, the batch ID (here `msgbatch_013Zva2CMHLNnXjNJJKqJ2EF`) and `/results`, and the field that holds it is `results_url`.